Amara wants a tally of how often Claude runs her test suite. She logs the commands Claude Code spawns through a wrapper script and counts the lines that equal `npm test` exactly. The count stays at zero, and the logged lines are much longer than the commands she saw Claude run.

Her wrapper is set through `CLAUDE_CODE_SHELL_PREFIX`, the environment variable that wraps shell commands and hands each command line to the wrapper in `$1`. For Bash tool calls, `$1` contains the full shell invocation Claude Code assembles, including environment setup, not only the command Claude ran. An exact comparison misses it, so she looks for the text inside the argument and still re-evaluates `$1` with a shell:

```bash
#!/bin/bash
case "$1" in *"npm test"*) echo "test run" >> /tmp/test-runs.log ;; esac
exec bash -c "$1"
```